Restricting fetchable URLs to the results of chosen custom tools takes a list of 1 to 128 tools with distinct names, for the web_fetch tool of a Managed Agents agent on Amazon Bedrock. Allowing no tool's results calls for "none", since a list with zero entries is rejected. Terraform reads the chosen tools through the Anthropic provider's `anthropic_beta_bedrock_agent` data source, at the read-only path `tools.agent_toolset_20260401.configs.web_fetch.url_sources.client_tool_results.only.tools`.